The ANSI color theme was added to Claude Code in version 0.2.30, released on April 2, 2025. Its stated purpose was better terminal compatibility for the colors that Claude Code displays. Version 0.2.30 contained one other change, which applied to Mac only: API keys began to be stored in the macOS Keychain.